**Q: I have a dict of agents, one per city, built with LlamaIndex and Claude. What makes them something a retriever can pick from?**

An `IndexNode` for each agent. In the Claude Cookbook recipe "Multi-document agents" (published March 2, 2024), each top-level node carries a text description, an ID and a link to the agent. In this Python, `wiki_titles` lists the cities and `agents` is your dictionary:

```python
from llama_index.core.schema import IndexNode

objects = []
for wiki_title in wiki_titles:
    wiki_summary = (
        f"This content contains Wikipedia articles about {wiki_title}. Use"
        " this index if you need to lookup specific facts about"
        f" {wiki_title}.\nDo not use this index if you want to analyze"
        " multiple cities."
    )
    node = IndexNode(text=wiki_summary, index_id=wiki_title, obj=agents[wiki_title])
    objects.append(node)
```

The description directs use toward specific facts about one city and warns against using that index to analyze multiple cities.